Before connecting to the Zoom RTMS signaling server, an app signs a comma-separated string made of the client ID, the meeting UUID or session ID, and the stream ID, in that order:

```javascript
`${process.env.ZOOM_CLIENT_ID},${idValue},${rtms_stream_id}`
```

The string is hashed with HMAC-SHA256, keyed by the secret held in the `ZOOM_CLIENT_SECRET` environment variable, and output as hex. The low-level RTMS connection example in the Zoom plugin, found in Anthropic's knowledge-work-plugins repository, stores the result as `signature`.